# Automatic and explicit prompt caching side by side

The Claude Messages API offers two ways to opt in to prompt caching, a feature supported on all active Claude models. They differ in where `cache_control` goes and in how much the developer decides.

| | Automatic caching | Explicit breakpoints |
|---|---|---|
| Where `cache_control` goes | Top level of the request body | On one or more content blocks |
| Effort to enable | The easiest option | Requires choosing blocks |
| Breakpoint position | Applied to the last cacheable block and moved forward as the conversation grows | Wherever the developer marks |
| ZDR (zero data retention) | Eligible | Eligible |

In the Python SDK, the automatic form is one argument:

```python
response = client.messages.create(
    model="claude-opus-5-6",
    max_tokens=1024,
    cache_control={"type": "ephemeral"},
    messages=conversation,
)
```

Explicit placement becomes useful when parts of a prompt update at different rates. System instructions that seldom change can take one breakpoint and RAG (retrieved document) context refreshed daily can take another, so that each is cached independently. The same control helps when optimizing cost. Good candidates for several breakpoints are RAG applications with large document contexts, agent systems that use multiple tools, long-running conversations that must keep context, and applications that optimize different prompt parts separately.

A prompt can define up to 4 breakpoints, and none of them adds a charge. Billing covers cache writes, cache reads and regular uncached input tokens, whatever the breakpoint count.

Data handling does not depend on the choice. With either method, Anthropic does not store the raw text of prompts or Claude's responses, unless a model's own data retention requirements apply or storage is needed to comply with law or combat misuse. ZDR restrictions apply to Covered Models.